**What are "agent tokens" in self-hosted Claude Managed Agents? Are they just another name for the server API key?**

No, they serve a different purpose. An agent token is a short-lived, signed token that your server sends along with an agent's MCP calls. The system that receives the call uses it to verify which agent is calling.

Agent tokens are optional, and they exist only on self-hosted Claude Managed Agents, not on the hosted service. They also matter in a migration: workload authorization grants that Anthropic signs aren't available on a self-hosted server. Your server is its own token issuer, so you have it sign a token for each agent instead.